**New to this. How do Virginia and Massachusetts split up their Medicaid provider manuals?**

Both divide them into many manuals, according to the state Medicaid policy checklist in the fraud-detection skill of Anthropic's anthropics/healthcare repository. Virginia's DMAS MES library has 22 per-service manuals. Each has PDFs for Chapters I through VI, with Chapters I and III shared, and the PDF URLs embed revision dates. Massachusetts's MassHealth Provider Manual Series has about 50 type-specific manuals. Each type has a Subchapter 4, holding the 130 CMR regulations, and a Subchapter 6, holding codes. Every MassHealth document is published as a PDF and DOCX pair, with `-N` suffixes that the checklist calls inconsistent. In both states curl works without a login.